**The `Content-MD5` header on file downloads**

`Content-MD5` is a header set by the `/content` endpoint that downloads file bytes in the Claude Compliance API, the sibling of `GET /v1/compliance/apps/chats/files/{claude_file_id}` (Get file metadata). Its value is base64 per RFC 1864 and is computed over the exact bytes served. The metadata endpoint has its own hash, the lowercase hex `md5` field recorded at upload time. When the two disagree, `Content-MD5` is authoritative.